The owner of a tutoring agency wants her Claude Team plan's monthly API credits to fund a quiz generator. She has searched the Claude Console for a redeem button, but the claim is made on claude.ai.

On a Team plan, she opens **Organization settings > Billing** on claude.ai; a Max or Ultra subscriber opens **Settings > Billing** instead. The **API credits** section there lets her select the Console organization that should receive the credits. Linking that organization is also how she accepts the program terms, published at https://www.anthropic.com/legal/credit-terms.

If the section is missing, eligibility is the thing to check, because subscribers who aren't eligible are not shown API credits on their settings page. Should she believe that her plan qualifies and still see nothing, the next step is to contact support.